A retail support chat sends simple turns to a cheaper Claude model and harder turns to a stronger one within the same conversation. After a handoff, the developer sees `model_binding_mismatch` in a response and starts searching for code that rewrote the message history.

No edit is implied by that label. The Claude API applies two checks to a replayed thinking block, which holds reasoning from an earlier turn. The prefix check asks whether the conversation before the block is unchanged, and the `model` field is outside what it compares, so a model switch alone never fails it. The model check is separate: it asks whether the current model reads blocks from the model that produced them, and it is the one reported as `model_binding_mismatch`. A block that the current model cannot read is dropped, and the request is not rejected. The developer should examine the routing between models.